**Q: I'm wiring Claude's Access Transparency events into our SIEM and assumed they'd stream in as they happen. How much delay should I plan for?**

Plan for up to 2 business days. Access Transparency events record human access to your covered content by Anthropic personnel, and they reach your Compliance API Activity Feed within 2 business days of the access. The feed is not a real-time alerting channel.

Configure SIEM alerting and scheduled exports with a lookback window that matches that delay. If you poll by `created_at` window, overlap consecutive windows by at least 2 business days for `anthropic_access` and `cmek_preserve` (content preservation) events, so a late-indexed event isn't dropped. To learn when an access actually occurred, read the event's `accessed_at` timestamp.